Anthropic's article "Reducing cost and improving performance with Claude Platform" carries an update note about its benchmarks. When it first appeared on September 8, 2026, the benchmarks reflected the cost and performance of using Opus 5 and Sonnet 5. Anthropic later re-ran several of those benchmarks so that they incorporate or highlight Opus 5.5, a model that launched on September 22, 2026.